An `ArgumentError` raised while constructing a message in Claude API Ruby SDK v2 (API version `2026-10-21`) can point to a missing `role:` or to a value outside the three message roles. `Anthropic::MessageParam.new` uses the role to decide which class to return. It also accepts keywords alone, which means a stored hash is passed as `MessageParam.new(**hash)`. When the role is known in advance, skip the `role:` keyword and name the class:

```ruby
# Both give an Anthropic::UserMessageParam
Anthropic::MessageParam.new(role: :user, content: "Hello, Claude")
Anthropic::UserMessageParam.new(content: "Hello, Claude")
```